**Q: Is it true that Claude prompt caching requires tagging individual content blocks on every request?**

No. Tagging blocks with `cache_control` is one option, called explicit cache breakpoints, and it is for choosing exactly what gets cached. Automatic caching is the other option, and it needs only one top-level `cache_control` field. The cache breakpoint then lands on the last cacheable block, and it moves forward as the conversation grows, so you don't reposition anything from turn to turn.

Both options serve the same purpose on Claude Platform. Prompt caching takes a prompt prefix that was cached from a recent request and reuses it, which lowers processing time and cost.